The ga4-performance-review skill belongs to HireOtto Marketing Skills, a plugin in the Claude marketplace. It reviews website and marketing performance in GA4 across comparable periods and identifies changes in acquisition and conversion. It also investigates the meaningful drivers, and it does this work using native batch reporting.